**Q: What ends up as the audience in the token Claude Tag sends to my authorization server? I'm unsure whether to fill in that Issuer URL box.**

A: The **Issuer URL** field decides it. If you fill it in, the identity token's audience is your authorization server's issuer identifier as you entered it, for example `https://auth.example.com`. That value must be an HTTPS URL on the same host as the token endpoint. Leave **Issuer URL** empty if your server requires the token endpoint URL as the audience. In that case the audience is the token endpoint address as the Claude Tag console stores it: the host is lowercased, a bare trailing slash is dropped, and the rest is kept as entered. In both cases, copy the console's **Audience** row into your verifier.